A product director at a furniture retailer has been handed a proposal from her engineers for an elaborate network of cooperating AI programs to handle order questions. It looks impressive, but she can't tell whether it is the right thing to fund.

Anthropic's guide "Building effective AI agents" gives her a test in its closing chapter, Chapter 04, "Looking forward: the future of building AI agents". It says: "Successfully implementing AI agents requires aligning technical complexity with business value rather than chasing the most sophisticated architecture you can build." By that standard, the question for her engineers is whether the value to the business justifies each layer of complexity in the design. The same chapter claims that organizations taking a measured approach, which begins with single agents to prove return on investment, consistently outperform those that over-engineer at the outset.